# Worked example: finding INC-2023-Q4-011 with BM25

A user of a retrieval-augmented generation (RAG) pipeline wants to know about incident "INC-2023-Q4-011". In this example from Anthropic's Claude with Google Cloud's Vertex AI course, the right answer lies in a document's Cybersecurity and Software Engineering sections. Semantic search, which matches by meaning, delivered Cybersecurity and Financial Analysis. It can return a section that is semantically similar even though the ID isn't in it.

The same question is then given to BM25 (Best Match 25), a lexical search algorithm that matches exact terms. The course's Python implementation is `BM25Index`:

```python
# Create a BM25 store
store = BM25Index()

# Add documents to the store
for chunk in chunks:
    store.add_document({"content": chunk})

# Search the store
results = store.search("What happened with INC-2023-Q4-011?", 3)
```

To see how BM25 reasons, trace the shorter query "a INC-2023-Q4-011" through its four steps. First, tokenization splits the query into two terms, "a" and "INC-2023-Q4-011". Second, each term is counted across all documents. Third, the terms are weighted by rarity, with less frequent terms scoring higher:

| Term | Frequency | Importance |
|---|---|---|
| a | 5 | Low |
| INC-2023-Q4-011 | 1 | High |

Fourth, BM25 returns the chunks with more instances of the higher-weighted terms, which here means chunks that mention the incident ID. A chunk containing only "a" gains little, because everyday words like "a" and "the" are much less important for search than a rare identifier.